A help-desk lead at a university press reuses an existing API key to end the Claude sessions of an editor who stayed logged in on a shared library computer. The request is answered with `403`.

One thing to check is the key's scope, meaning the permission attached to it. In a Claude Enterprise organization, an API key that calls the Claude API's Sign Out User endpoint, `POST /v1/organizations/users/{user_id}/sign_out`, needs the `write:members` scope. A key without it gets `403`. The help-desk lead should repeat the call with a key that has `write:members`, along with the header `anthropic-beta: admin-user-sign-out-2026-10-08`, which this beta endpoint requires on every request.

The same status is also returned when the target member is protected from that key or token, for example a membership admin, so the error message is worth reading first.